# What Claude Code and a JetBrains IDE exchange

A dedicated plugin links Claude Code with most JetBrains IDEs, including GoLand, PhpStorm, WebStorm, Android Studio, PyCharm and IntelliJ IDEA. Once connected, information moves between the editor and Claude Code in four ways, and each one has a different trigger.

**Selection context is automatic.** Whatever text is selected, or whichever tab is current, gets shared with Claude Code without any action from you. A `Read` deny rule excludes a file from this sharing.

**File references are inserted by you.** Pressing `Cmd+Option+K` on Mac, or `Alt+Ctrl+K` on Linux and Windows, inserts a file reference, for example `@src/auth.ts#L1-99`.

**Diagnostics are read through a tool call.** Inspection diagnostics are the problems the IDE detects, such as lint and syntax errors. Claude reads them by calling the `getDiagnostics` tool. Claude Code does not ask the plugin for diagnostics on its own after an edit.

**Code changes appear in the IDE.** Claude Code opens its changes in the IDE's diff viewer instead of the terminal. The **Diff tool** entry in `/config`, backed by the `diffTool` setting, controls this: `auto` uses the IDE and `terminal` keeps diffs in the terminal. That entry is listed only while Claude Code is connected to the IDE, so start `claude` in the JetBrains terminal, or run `/ide` first from an external one.

To open Claude Code straight from the editor, press `Cmd+Esc` on Mac or `Ctrl+Esc` on Windows and Linux. The Claude Code button in the UI does the same.